Bun is already installed on a freelancer's laptop, where he experiments with the email-agent demo from the anthropics/claude-agent-sdk-demos repository. He needs to update the email database schema once, and creating a separate script file for a single run feels like too much.

The demo lets him run a migration, meaning a SQL file that changes the schema, as an inline script passed to `bun run -e`. The script imports `Database` from `'bun:sqlite'` and `readFileSync` from `'fs'`, opens the database, reads the SQL file as `'utf-8'` and executes it with `db.exec(migration)`:

```bash
bun run -e "
import { Database } from 'bun:sqlite';
import { readFileSync } from 'fs';

const db = new Database('database/emails.db');
const migration = readFileSync('database/migrations/add-imap-uid.sql', 'utf-8');
db.exec(migration);
console.log('Migration complete!');
"
```

The inline script uses single quotes inside the double-quoted shell argument.